**I like that Claude can crunch attachments in Chat, but I want users to see and approve each command first. Is there a setting for that in Claude Desktop on 3P?**

Yes. An admin sets `"Bash"` to `"ask"` in the `builtinToolPolicy` configuration key. Claude then asks before each command in the advanced file analysis sandbox, the local VM where Chat in Claude Desktop on third-party (3P) runs code against attached files. Without that setting, sandbox commands run with no approval prompt, including commands that upload data to a host in `allowedEgressHosts` or run something downloaded from one.

The policy isn't limited to Chat: it also applies to tasks and Code sessions, so plan for the change in those sessions too.